**Q: At turn 12 my user switches projects and Claude needs to know. How do I tell it without paying to reprocess the first eleven turns?**

Append the update to `messages` and leave the top-level `system` alone. Prompt caching on the Claude API matches prefixes, so a message added at turn 12 invalidates nothing earlier.

Where mid-conversation system messages are supported, add one after the user turn:

```json
{"role": "user", "content": "Let's look at the other repo now."},
{"role": "system", "content": "Active project is now the mobile app."}
```

No beta header is needed. The models are Claude Opus 4.8, 5, 5.5 and 5.6, Fable 5, 5.1 and 5.2, Mythos 5, 5.1 and 5.2, Sonnet 5.5 and 5.6, and Haiku 5.5, subject to platform; Claude Sonnet 5 is excluded. Where they're unsupported, put the same text in a user message.